# Case study: turning a loose Claude chat into a working project

Milo, a developer on the Claude Pro plan, had one long standalone chat about a parsing library and a fresh classic project waiting for it.

He began by moving the chat. Next to its name he clicked the three-dot menu, chose "Add to project," searched for the project in the Move chat modal and clicked it. Had he picked the wrong one, the same dropdown menu would have let him move the chat to a different project or remove it from the project.

Next he wanted consistent answers. He clicked "Set project instructions," wrote that replies should be brief and lead with code, and clicked "Save instructions." Claude applies such instructions to each chat within the project.

Over the following weeks he uploaded documents and code snippets to the project knowledge base, the space whose contents all the project's chats use. As that knowledge approached the context window limit, Claude enabled RAG mode on its own to expand the project's capacity. This automatic step applies to paid plans.

Memory needed no setup. It is on by default for Pro, as it is for Free, Max and Ultra, on the web, Claude Desktop and Claude Mobile; on Team and Enterprise plans, availability is up to owners. One afternoon Milo wanted to try a throwaway redesign without drawing on or adding to the project's memory. Before sending his first message, he turned off "Memory" in the "+" menu, an option that exists for chats outside projects too.